**Web search and fetch on a self-hosted Claude Managed Agents server**

*I assumed agents could search the web out of the box. Is that true when we host the Managed Agents server ourselves?*

That assumption doesn't hold on a self-hosted Claude Managed Agents server. Before agents can search or fetch, you have to turn on web tools for the server. Even then, the set of web tools that exist depends on the inference provider your server uses.

The same dependency affects agent definitions. When you define an agent, with its model, system prompt and versions, some fields depend on the inference provider too. Check what your provider supports before you carry over an agent definition written for Anthropic's hosted service.